Adam Webster, architect of the Claude-powered K-12 learning assistant RileyBot, compared the arrival of AI in schools with the earlier arrival of social media. With social media, he said, "the horse was out of the gates by the time schools got to it," and there still isn't a safe version for students. He said AI is different in that schools have an opportunity to be first and create a safe version, and he noted that students will use AI tools anyway.